Claude usage bundles, which are prepaid usage credits for Pro, Max, Ultra, and Team plans, come in three sizes. The $50 bundle carries a 10% discount and costs $45. The $250 bundle carries a 20% discount and costs $200. The $1000 bundle carries a 30% discount and costs $700. Prices and plans are subject to change at Anthropic's discretion.